An operations director at a logistics firm wants to hear how people in ordinary business roles, outside engineering, put an AI agent to weekly use. Anthropic's customer Q&A "How Miro's champions run their week with Claude Cowork" fits that need. Miro is the company building a collaborative workspace where agents and teams converge, and Anthropic spoke with three of its employees: Kate Hostetler, Senior Product Marketing Manager; Nicole Judson, Influencer Marketing Manager; and Betty Woods, Scaled Success Lead for Global Programs. The Q&A says Claude Cowork spread across Miro on the strength of what these champions were building. Their creations included an influencer content reviewer, an automated project tracker, and a thought partner that pressure-tests half-formed problems before there is anything to draft. The director can compare those three examples with her own teams' work.